Omar is writing the small public HTTPS service that will accept callbacks for his company's agents, and he needs to know what to do with each incoming POST before passing it on. In the MCP Events extension (SEP-3415, created 2026-10-05), this component is the webhook receiver, and it may be a forward proxy that sits in front of the client. The non-normative SDK guidance lists its work.

The receiver accepts the POST and looks up the right secret using `X-MCP-Subscription-Id`. With that secret it verifies the Standard Webhooks signature. It then checks that the timestamp is fresh. Finally, it routes the event to the correct subscription iterator, which is the stream of events that the client code reads. Omar's draft only forwarded request bodies, so he adds the secret lookup, the signature verification and the freshness check.